**Q: How do I make Claude stop after one token? Is there a header for that?**

Use the `max_tokens` request parameter and set it to 1:

```json
"max_tokens": 1
```

With that value in a Claude API request, Claude's response is limited to a single token. This appears in the evaluation output of the Claude Cookbook's "Retrieval augmented generation" guide (July 2, 2024).

The "header" label came up there too. An answer generated by Claude 3 Haiku called the setting a header, and the judge, Claude 3.5 Sonnet, noted that wording as a minor difference from calling it a request parameter. It still passed the answer, since the name (`max_tokens`) and the value (1) were both right.